# Decision guide: stop, respawn, remove or shut down Claude Code background sessions

Claude Code background sessions run without a terminal and are hosted by a process called the supervisor. They are part of agent view (`claude agents`), which is in research preview. Several shell commands end or restart them, with different reach.

**Unsure what the session is doing?** Look first. `claude logs <id|name>` prints its recent output, and `claude attach <id|name>` opens it in this terminal. Passing a name needs v2.1.290 or later.

**Halt one session:** `claude stop <id>`. `claude kill` is accepted too.

**Restart one session:** `claude respawn <id>`. It works on a running or a stopped session, and a session with a saved conversation resumes it. One use is picking up an updated Claude Code binary.

**Restart the running sessions:** `claude respawn --all`, for example to move them onto an updated binary.

**Take a session off the list:** `claude rm <id>`. A worktree that Claude created for it is removed as well when that is safe. The transcript remains on your machine, available through `claude --resume`. Claude Code can refuse because of the worktree, and the retry depends on the reason:

- Unpushed commits: `claude rm <id> --discard-unpushed <commit>@<worktree-id>` discards the worktree (v2.1.260 or later).
- Worktree couldn't be removed: `claude rm <id> --force-remove-worktree <worktree-id>` removes the directory anyway (v2.1.268 or later).

Copy either command from the `claude rm` message offering it.

**Shut down the supervisor and its sessions:** `claude daemon stop --any`.

**Shut down only the supervisor:** add `--keep-workers`, which leaves background sessions running for the next supervisor to reconnect to. A fresh supervisor starts with the next `claude agents` or `claude --bg`.